**If I ask the research agent for a "one-pager" instead of an "executive summary", that should still count as a trigger for the briefing skill, right?**

Yes. The executive-briefing skill in the research agent of Anthropic's claude-agent-sdk-demos repository lists "one-pager" among its activation triggers, the phrases whose mention in a conversation activates the skill. The full list has nine phrases: "executive summary", "executive briefing", "C-suite", "board presentation", "leadership team", "stakeholder update", "management report", "one-pager" and "key takeaways". A request for key takeaways or a stakeholder update therefore matches the list just as a request for an executive summary does.